Some actions in a Claude Code session run at once while others wait for a classifier model to review them. The split comes from four ordered steps, and the earliest match decides. Permission rules (allow, ask, deny) come first, then automatic approval for read-only actions and working-directory file edits, then classifier review for most of what remains, and finally a block reason handed to Claude when the classifier refuses. Exceptions apply to steps one, two, and three, so an allow rule doesn't keep a protected-path write away from the classifier. This sequence is the decision order of Claude Code's auto mode.